**Questions new users ask about Claude and their Google files**

*Will Anthropic train on what Claude reads from my Gmail, Drive, or Calendar?*
Connector data from those three services is not used for model training. Be aware of an exception on consumer products, for example Claude Free, Pro, Max, Ultra, and Claude Code used with those accounts. If you have opted to allow your chats and coding sessions to be used for training, anything you copy and paste from Gmail, Drive, or Calendar may be used to improve the models, and so may Claude's replies that contain specific information from these connectors.

*Does everything that touches my calendar follow the same rules?*
No. Claude Meetings, which is in beta, relies on your Google Calendar connection too, but it works differently from the privacy and data handling of the Google Workspace connectors.

*I edited a Google Doc after adding it to a chat. Is Claude working from the old text?*
It isn't. The document keeps syncing with the latest version in Google Drive.

*What if the document's owner removes my access?*
Its contents are no longer viewable in the conversations where you added it. Claude removes the document preview and keeps the conversation history.

*Do I have to stop typing while Claude edits my Google Doc, Sheet, or Slides file?*
You can both edit at once. Claude reads the file's current content again before every change it makes. When a lot of editing is going on in the file, check the outcome.